# Troubleshooting Claude Code network and gateway variables after 2.1.319

These entries cover behavior that changed in Claude Code 2.1.319, released November 6, 2026. Check your version with `claude --version`.

## Automatic certificate repair doesn't run behind a TLS-inspecting proxy

**Cause:** Claude Code has an automatic certificate repair for TLS-inspecting proxies. From 2.1.319 it no longer ran when `ALL_PROXY` was the only proxy variable set.

**Fix:** Put the proxy's http:// URL in `HTTPS_PROXY` instead.

```bash
export HTTPS_PROXY=http://proxy.example.com:8080
```

## `CLAUDE_CODE_PROXY_RESOLVES_HOSTS` in a settings file has no effect

**Cause:** Where the host manages the network, the release took away the ability of settings files to set this variable.

**Fix:** Set it in the process environment, so that it is present in the environment of the process that runs Claude Code.

## Auto mode's server-side check stays off behind an LLM gateway

**Background:** Auto mode can have the server check tool calls. Behind an LLM gateway, 2.1.319 made `CLAUDE_CODE_AUTO_MODE_SERVER=1` enable that check, including when `CLAUDE_CODE_DISABLE_EXPERIMENTAL_BETAS` is set.

**Fix:** Set the variable.

```bash
export CLAUDE_CODE_AUTO_MODE_SERVER=1
```

**If that isn't enough:** Find out where `CLAUDE_CODE_DISABLE_EXPERIMENTAL_BETAS` comes from. When it is your organization's managed settings that set it, `CLAUDE_CODE_AUTO_MODE_SERVER=1` must appear in the managed settings too, so ask whoever maintains them to add it there.